A company selling a booking chatbot to hair salons provisions a separate area on Claude Platform for every salon that signs up. One morning onboarding stalls, and the logs show a `400` error with the message `Workspace limit reached`.

Those areas are workspaces, the units that organize API usage within an organization. An organization can have a maximum of 1,000 workspaces by default, and creating a workspace while at that limit returns exactly this error.

Two kinds of workspace stay outside the count: archived workspaces and the default workspace that every organization has. If the company still keeps active workspaces for salons that left long ago, archiving them removes them from the total. If it really needs more than 1,000 active ones, the step to take is contacting its account team. The provisioning code can also match on the status and message to alert an operator.